Typing one and the same one-time code twice can make an SSH host turn down the sign-in for file transfer, which leaves previews, attachments, the Changes pane, and copied plugins off in a Claude Desktop SSH remote session. The app reports this with a notice whose second sentence contains "refused the second sign-in". For a host where it recurs on every attempt, switch to authentication that doesn't prompt, for example a key kept in the SSH agent, then restart the app and open a new session.